A slower sending pace is advised for some Claude requests with a JSON output schema, and reusing a single schema doesn't remove the need. The advice covers workspaces with a customer-managed encryption key, organizations with HIPAA readiness turned on, and traffic on Claude Models on Google Cloud (Google managed) or Amazon Bedrock. All of these face higher odds of 429 or 529 schema compilation errors.